Three kinds of meeting data get three separate processors in one Zoom integration design. Spoken audio is turned into text by Deepgram speech-to-text, video is handled by face/OCR detection, and the transcript is analyzed by a natural language processing (NLP) pipeline using OpenAI GPT. This routing of real-time media streams (RTMS) comes from the example AI pipeline architecture in the AI Integration guide, part of the partner-built Zoom plugin in Anthropic's knowledge-work-plugins repository.